# How to add a design system on your own computer in Claude Desktop on 3P

A design system is a folder of plain files that describes a brand's colors, type, logos, and rules. Claude uses it when it creates designs and slide decks in Claude Desktop on third-party (3P). Any user can add one, and only that user can use it. You need Claude Desktop 5.11492.0 or later, with **Artifacts** on and **Design**, **Slides**, or both on. Before version 6.6395.0, **Design** must be on.

## Check the folder first

- `README.md` has to sit at the top level of the folder.
- The folder's name becomes the title of the design system, so rename the folder now if you want a different title.
- You can add up to 4,080 files and 256 MB. Versions before 20.10192.0 stop at 1,024 files.
- Any file larger than 20 MB is skipped.
- If your administrator set `allowedWorkspaceFolders`, the folder must be inside one of the allowed folders.

## Add it

1. Open **Settings > Design systems**.
2. Click **New design system** and select **From a folder**. Before Claude Desktop 20.10192.0, the button opens the folder picker directly.
3. Choose the folder and confirm.

A folder named `Acme Design System` appears as a row with that title.

## Manage it afterward

Each design system added from a folder has a **⋯** menu on its row with three commands:

| Command | Use it to |
| - | - |
| **Update** | Choose the folder again and load its files |
| **Set as your default** | Make this design system your default |
| **Remove** | Remove the design system |